**A 64-domain cap and no paths for web fetch**

A developer moving domain filters from the Messages API server tools to Claude Managed Agents should check list length and paths. Managed Agents, which is in beta, caps every list at 64 domains. It also does not accept a path on any domain given for the `web_fetch` tool. The field names carry over without change: on both products they are `allowed_domains` and `blocked_domains`.